Claude Code and `docker compose` both read the environment variable `ANTHROPIC_BASE_URL`. A developer working with a self-hosted Claude Managed Agents server sets that variable in one dedicated terminal so that the `ant` CLI reaches the server:

```bash
export ANTHROPIC_BASE_URL=https://cma.example.com
```

Because the two tools read the same variable, neither should be run in that terminal.